**Code review: a batch of topic summaries with the Python Claude Agent SDK**

The submitted function is called once for each of several unrelated topics:

```python
from claude_agent_sdk import ClaudeAgentOptions, query

async def research(topic):
    messages = []
    async for msg in query(
        prompt=f"Research {topic} and give me a brief summary.",
        # WebSearch is the only tool the agent has
        options=ClaudeAgentOptions(model="claude-opus-5-5", allowed_tools=["WebSearch"]),
    ):
        messages.append(msg)
    return messages
```

**Approved: the use of `query()`.** The topics are independent, one-off questions, and each benefits from fresh context. The stateless `query()` function suits such work, including when the tasks are processed in parallel.

**Change requested: the comment is wrong.** `allowed_tools` names the tools Claude may use freely, without asking for approval. Listing `WebSearch` is correct, because that permission is critical for autonomous operation. The list does not limit which tools exist. Unlisted tools stay available and require approval before use, while read-only tools like `Read` are always allowed by default. If the intent is for a tool to be gone, add it to `disallowed_tools`, which removes it entirely from Claude's context. Omitting it from `allowed_tools` does not have that effect.

**Change requested: the run is not self-contained.** Since claude-agent-sdk 0.2, the SDK by default loads user and project Claude Code settings just like the interactive CLI does. CLAUDE.md, MCP servers and hooks from those settings come into the run. Pass an empty list to leave them out:

```python
options=ClaudeAgentOptions(
    model="claude-opus-5-5",
    allowed_tools=["WebSearch"],
    setting_sources=[],
)
```